Memories are the items held in a Claude Managed Agents (beta) memory store, the workspace-scoped storage that survives across sessions. Each one is a separate text document of at most 100KB. It sits at a `path` inside the store and has an ID of the form `mem_...`. Creation works by `path`, whereas reading, updating and deleting a single memory work by ID:

```http
/v1/memory_stores/{memory_store_id}/memories/{memory_id}
```